**I'm new to administering Claude Enterprise. Our audit export has a row called `org_domain_add_initiated`, but I can't find a domain name in it. Is the export broken?**

Your export is fine. `org_domain_add_initiated` records that domain capture was initiated for your organization, and it lists no event info fields, so no `domain` value is defined for it. It has no entity type either. The domain name appears in a different event, `org_domain_verified`, which is logged when domain capture is verified and carries a `domain` field in `event_info`. The initiation event was added to the Enterprise audit logs on 2024-09-04, and it's useful for seeing when the process began through the `created_at` column.